`sessions.update()` changes a session's agent configuration in Claude Managed Agents (beta) only while the status is `idle`. A session that shows `running` has to be interrupted first. One caution applies to sessions that use async tools: there, `running` can mean that the agent is doing nothing but waiting for a call. An interrupt ends that work, so the status deserves a closer look before a developer stops the session to edit `agent.tools` or `agent.mcp_servers`.